To identify a competitor at the top of a one-page sales reference, a team records the rival's name and logo, when the page was last updated, and, where the team tracks it, the win rate against that rival. Next come four basics: what the rival does in a single sentence, who its target customer is, how its pricing model works in summary, and what key developments are recent. In the battlecard format of the competitive-brief skill, part of Anthropic's marketing plugin, these are the Header and the Quick Overview.